Does restoring a backup of self-hosted Claude Managed Agents destroy the database you were running? Not at the swap. The backup is first loaded into a second database, which then takes over the name your servers already connect to, so no connection setting has to be edited. The database it replaces is only renamed. Look for it on disk under its former name plus a suffix, as `<database>_upgraded`.